Not every generated file in a chat can be removed individually with the Claude Compliance API. A cleanup script that walks a message's `generated_files` array will meet two ID prefixes, and for one of them no standalone delete exists. That prefix is `claude_gen_file_...`. Pointing the request at `/v1/compliance/apps/chats/files/*` does not help, because those endpoints answer such an ID with a 400 whose message begins `Invalid claude_file_id format`. Files with a `claude_file_...` ID follow a separate deletion procedure.